**One of my MCP servers uses OAuth and another just takes a fixed token. I assumed Managed Agents vaults were OAuth-only, so does the fixed token need to go somewhere else?**

Both can go in vaults. A vault in Claude Managed Agents (beta) is a store of credentials that Anthropic manages for you, and it accepts two kinds of MCP credential. The first is OAuth, which comes with auto-refresh. The second is a static bearer token, which is the fixed token that your other server expects.

For your setup, store an OAuth credential for the first server and a static bearer token for the second. Automatic refresh is a feature of the OAuth kind. Sessions get access when you attach the vault through `vault_ids`.